# Decision guide: which spans reach a Claude API telemetry destination

A telemetry destination in the Claude API is an organization-level OpenTelemetry target: an OTLP/HTTP endpoint with its delivery headers, its span content setting and its workspace coverage. Three fields decide whether spans arrive there.

## Which workspaces should it cover?

Choose by `workspaces.type`.

- **The whole organization:** use `all`. It keeps no list and takes in the default workspace, archived workspaces and any workspace created afterward.
- **A fixed set of workspaces:** use `include`. Only listed workspaces are covered, so a new workspace stays out until it is on the list.
- **Nearly everything:** use `exclude`. All workspaces other than the listed ones are covered, and that includes a newly created workspace until it is added to the list.

## Should two collectors see the same workspace?

Register a destination for each collector and let both cover the workspace. The API sends a workspace's spans to each enabled destination that covers it. For the same reason, leaving a workspace off one destination doesn't stop its spans from reaching another enabled destination that covers it.

## How should deliveries be stopped?

Two switches exist at different levels.

`traces.enabled` is a boolean that controls whether the destination receives traces. Setting it to false leaves the destination's other settings in place.

`state` applies to the destination as a whole. With `type` `enabled`, the destination receives the spans of its covered workspaces. With `type` `disabled`, the API delivers nothing to it. Expect a permanent gap for that period, since spans produced while a destination is disabled aren't sent afterward.